**Why the invoice shows only one spender**

A finance analyst named Tomás opens the model provider's monthly invoice, hoping to see which developers drove costs. Every dollar appears under a single identity, and he assumes the report is broken.

The report is correct. His company routes Claude Code traffic through a Claude apps gateway, and by default the gateway forwards all inference through one shared upstream credential, meaning the credential it uses to call the provider. The provider therefore attributes everything to that credential, not to individual developers.

There is one exception: on Amazon Bedrock, per-developer AWS cost attribution changes this behavior. Separately, if Tomás's real aim is to keep any one person from overspending on the shared credential, the gateway's spend limits can give each developer, group, or the whole organization a daily, weekly, or monthly ceiling.